**Guest checks on an older Claude app install**

Choosing **Restrict** or **Channel only** under **How should Claude work in channels with guests** makes Claude Tag look for guests in a Slack channel before it replies there, for channels whose scope has that setting. An install of the Claude app that is older than the permission behind this check cannot perform it. Claude then posts that it "can't check this channel for guests because it's missing the required Slack permission", and the permission named in the message is `users:read`.